A proxy can be the reason that risk detection is missing from a self-hosted Claude Managed Agents console. If your deployment has more than one proxy, review each of them, since the rule applies to all. Two things need to get through together: the caller's `Authorization` header, and the request it belongs to, at the path `/cma-server/console/features`.